Tiers is the page in a Claude for Government organization that lists the seat tiers available to that organization. A seat tier decides which models a member can use and how much. The tenant, which is the agency's deployment and holds its organizations, can let an organization create its own tiers.